A medical writer, Anselm, pulls drug and protein details into a review article through Claude. One entry looks out of date, and he wonders who stands behind the data and who owns it.

He is using the ToolUniverse integration, a desktop extension in the Claude Desktop App. ToolUniverse provides access to third-party scientific databases and services, such as UniProt, DrugBank, and PubMed, and it acts solely as an integration platform. All copyrights and intellectual property rights for the data, content, and services belong to their original sources and owners. ToolUniverse bears no responsibility for the accuracy, completeness, or continued availability of those external resources.

For Anselm, this means the doubtful entry is not something ToolUniverse vouches for, and the rights to it lie with the original owner. Nor does ToolUniverse answer for whether a database he relies on stays available.